**Q: I'm new to tool use with the Claude Messages API. After my Python code runs the tools Claude asked for, do I just add the results to the conversation and send it again?**

One step comes before that. Append Claude's whole reply to the message history as an assistant message first, and only then append the user message that carries the tool results. With the Anthropic Python SDK, where `response` is what `client.messages.create` returned and `MESSAGES` is your history list:

```python
MESSAGES.append({"role": "assistant", "content": response.content})
MESSAGES.append({"role": "user", "content": tool_results})
```

Here `tool_results` is your list of `tool_result` blocks, one for each `tool_use` block (tool request) in Claude's turn. Pass `response.content` in full as the assistant content. The order is assistant reply, then user results, then the next request with the updated history.